**Why no tab opened after an artifact was published**

Claude Code usually opens the browser after first publishing an artifact, its live page on claude.ai. If the machine running the session showed no new tab, consider where the prompt came from. A prompt typed at the terminal will open the browser there the next time Claude publishes that artifact. A prompt that arrived from claude.ai, Claude Desktop, or the Claude mobile app does not open a tab on the session's machine, which is the expected behavior for prompts sent through Remote Control.